**Kind first for most resources, folder or type for vaults**

Getting a Claude Managed Agents file detected by its name alone requires putting the resource kind at the very start, as in `agent.md` or `environment_staging.yaml`. A qualifier in front breaks the match, which is what happens to `staging-environment.yaml`. No filename ever turns a file into a vault; that takes direct placement in `vaults/` or an explicit declaration:

```yaml
type: vault
```

The command applying these rules is `ant apply`, from the Anthropic CLI (2.18.0 or later), during a directory walk.